**Next quarter we move our service from JDK 11 to JDK 21. Should I budget time to rework the code that talks to Claude?**

The Claude calls need no rework. The Anthropic Java SDK (`com.anthropic:anthropic-java`) requires Java 8 or later, so JDK 11 and JDK 21 are both supported, and the API calls are identical on every supported JDK. A line such as `client.messages().create(params)` stays as it is before and after your migration.

Check one thing separately if you use the client-side MCP helpers. That add-on, `anthropic-java-mcp`, has its own documented Java version requirement, so don't assume that the Java 8 floor of the core library applies to it.